A restaurant group's menu agent has two requests waiting: first to back up the current menu file, then to overwrite it with autumn prices. The operations manager allows the second and plans to read the first later, assuming that the requests form a queue.

They don't. With async tools in Claude Managed Agents (beta, header `managed-agents-2026-04-01`), the agent calls tools from scripts, and a confirmation holds one call only. A call that is allowed can start while an earlier call still waits, so the overwrite can run before any backup exists.

Leaving a request unanswered doesn't block its purpose either. Before anyone answers, the agent can reach the waiting call's goal in another way. The developer should plan for any order and, where the backup must come first, check for it in the code that performs the overwrite.